**Q: Product changed its mind and the Claude Message Batch I started ten minutes ago is no longer needed. Is there an abort call in the Python SDK?**

Yes. The method is `cancel()` on `client.messages.batches`, and it takes the ID of the batch, which you received from `create()`:

```python
cancelled = client.messages.batches.cancel(message_batch.id)
print(f"Status: {cancelled.processing_status}")  # "canceling"
```

The returned object exposes `processing_status`, the same field you read when polling a batch, and after this call it shows `"canceling"`. Mind the exact string if your code compares against it: one "l" and an "-ing" ending. The similar word `"canceled"` appears elsewhere in the Message Batches API, as a `result.result.type` value on individual results.